**Can Claude actually use websites, or does it only read text I paste in?**

It can use them. Claude in Chrome lets Claude work inside the Chrome browser alongside you. There it does three things on websites: it reads what is on a page, it clicks, and it navigates from one place to another. You aren't limited to copying page content into a chat, because Claude works on the pages in the browser you already use. Two conditions apply. Claude can't sign in to a site for you, so you log in first where authentication is required. And by default Claude in Chrome asks before sensitive actions, which you can approve or deny one at a time.